**Steps to install the QuickBooks plugin in Claude?**

Intuit QuickBooks in Claude installs from the Plugins page:

1. Go to Plugins at claude.ai/plugins.
2. Search for "QuickBooks."
3. Select "Intuit QuickBooks," then click "Add."
4. Click "Finish setup" if you see it.
5. Click "Try in chat."

The plugin is available in the United States for all Claude plans on web and desktop. Team and Enterprise users need an Owner or Primary Owner to add the plugin and connector first. You connect your QuickBooks account afterward, the first time you use the plugin.